A wedding photographer notices that a client's PayPal payment is always a little larger than the amount her QuickBooks shows arriving in the bank, and she fears an error in her books. The gotchas reference of the month-end-prep skill in Anthropic's small-business plugin explains the gap. QuickBooks often records the net bank deposit, after PayPal fees, while PayPal's transaction report shows the gross sale amount. Comparing gross to net will always show a discrepancy equal to the fee.

In the reference's Bad example, a PayPal settlement of USD 500.00 is set against a QuickBooks deposit of USD 484.80, and the USD 15.20 delta is flagged as a reconciliation error. That USD 15.20 is PayPal's 3.04% processing fee in the example, and the reference calls it expected and correct. The proper comparison uses the net payout from PayPal's settlement report.